**Q: Where does the "40x faster" number for Matillion's Maia come from?**

The figure comes from one customer's experience, as reported in Anthropic's Matillion case study. Sophisticated data transformations that had taken that Matillion customer 40 hours took 1 hour with Maia, Matillion's Claude-powered AI assistant for building data pipelines. Going from 40 hours to 1 is the 40x speedup in pipeline creation that the case study highlights, and the same comparison appears in its title. Because the number describes a single customer's transformations, it should not be read as an average across all Matillion customers or all pipeline types.